**Q: What am I vouching for about originality when I contribute to claude-tag-plugins?**

You vouch for two things, both in Section 5 of the claude-tag-plugins Individual Contributor License Agreement (CLA) v2.2. First, you represent that each of your Contributions is your original creation. Submissions on behalf of others are handled separately, under section 7 (Third-Party Work).

Second, you represent that your submissions include complete details of any third-party license or other restriction associated with any part of your Contributions. Related patents and trademarks are named as examples, and the list is not limited to them. This disclosure covers the licenses and restrictions of which you are personally aware.